**Q: I'm new to Zoom's API. Which calls do I use for the basics: creating a whiteboard, looking one up, updating it, deleting it?**

Those are the five operations under the Document tag of the Zoom Whiteboard API, as listed in the Whiteboard reference of the partner-built Zoom plugin for Claude:

```
GET    /whiteboards                  ListWhiteboards
POST   /whiteboards                  newWhiteboardCreate
GET    /whiteboards/{whiteboardId}   GetAWhiteboard
PUT    /whiteboards/{whiteboardId}   UpdateAWhiteboardMetadata
DELETE /whiteboards/{whiteboardId}   DeleteAWhiteboard
```

The right-hand column is the operation ID. On `/whiteboards`, GET lists all whiteboards and POST creates a new one. On `/whiteboards/{whiteboardId}`, GET retrieves that whiteboard, PUT updates its basic information and DELETE deletes it. All paths are relative to the base URL `https://api.zoom.us/v2`.